Consistent first-week plans across an HR team come from everyone running one set of saved instructions in Claude. The author shares the skill that holds them, which is possible on Team and Enterprise plans when the organization has not disabled skill sharing. One step then falls to each People partner: switching the skill on. After that, a partner can run `/first-week-plan` and build the plan the way its author does.